503 Service Unavailable is what the Compliance API's messages endpoint returns in place of local session transcript content while an organization's customer-managed encryption key cannot be used. Session metadata continues to be listed during that time. When the key is usable, an organization with customer-managed encryption keys receives transcripts of local sessions, meaning sessions on users' machines, as usual.